A town council's archivist has a folder of meeting minutes in PDF form. Some days he needs them joined into one document, and other days he needs a plain text copy of each. The function `batch_process_pdfs` in the pdf skill's reference in Anthropic's anthropics/skills repository does both with pypdf, selected by its `operation` argument.

The `'merge'` operation, which is the default, opens each file as a `PdfReader`, adds every page to one `PdfWriter` with `writer.add_page(page)`, and writes `batch_merged.pdf`. The `'extract_text'` operation concatenates `page.extract_text()` for each PDF and writes the result as UTF-8 to a file of the same name with `.pdf` replaced by `.txt`:

```python
reader = PdfReader(pdf_file)
text = ""
for page in reader.pages:
    text += page.extract_text()

output_file = pdf_file.replace('.pdf', '.txt')
with open(output_file, 'w', encoding='utf-8') as f:
    f.write(text)
```

Merging yields one file in total, while text extraction yields one file per PDF.